**Running a Managed Agents server that can't link replies to sessions**

A self-hosted Claude Managed Agents server finds the session behind a model reply through a record that it keeps for each reply. An operator who doesn't want those records can end them, and accepts that the lookup stops working. The removal from the database is permanent and usually finishes within 2 hours of the last restart, while copies already captured in backups remain. The setting for this is `store.model_request_retention_days`, and the value is `0`.